The IT lead at a logistics firm, Olga, is replacing the login system behind the company's MCP server. She dreads asking every client developer to sign up again with the new system.

Client ID Metadata Documents (CIMD) remove that step. With CIMD, an MCP client's ID is an HTTPS URL that hosts a JSON description of the client. The client can use the same ID with every authorization server that supports CIMD, so it doesn't need to register again when the MCP server changes authorization servers.

Olga's replacement should therefore support CIMD. She looks for this line in its metadata, which is how support is advertised:

```json
"client_id_metadata_document_supported": true
```

If the line is missing, she checks the product's settings. In some products an administrator has to enable CIMD, or list the client domains that the server accepts.